The `@<marketplace>` suffix on a Claude Code plugin install names the marketplace, or plugin catalog, to install from, and it makes Claude Code refresh that catalog before looking the plugin up:

```text
/plugin install <name>@<marketplace>
```

Leave the suffix off and less gets refreshed. `claude plugin install` in the shell searches the catalogs it already has without refreshing them first, while `/plugin install` in a session refreshes only marketplaces that have auto-update on.